Tomás, a freelance developer, has agreed to build a Node.js service that listens for Zoom events and then acts through Zoom's API. He has the Zoom plugin for Claude, which is partner-built, and he wonders which of its skills relate to his job.

The plugin's "Rivet Event-Driven API Orchestrator" use-case guide answers with a skill chain, a list of the plugin skills that go with the use case. It has four entries, in this order:

- `rivet-sdk`
- `oauth`
- `rest-api`
- `team-chat`

The list lines up with the pattern itself. The backend is built with Rivet, it aims to reduce custom OAuth boilerplate, it performs Zoom REST API actions, and Team Chat is one of the Zoom surfaces that it can compose. Tomás can work from those four skills.